**Reading the result without a second call**

Sofia's dashboard saves a new usage cap, then fetches the whole list again just to refresh one row.

The extra fetch is avoidable. Set Workspace Rate Limits (`POST /v1/organizations/workspaces/{workspace_id}/rate_limits/{rate_limit_id}`, in the Claude API's beta organization API) returns a `BetaWorkspaceRateLimit` object: the targeted group's entry with the request applied, in the shape that `GET /v1/organizations/workspaces/{workspace_id}/rate_limits` returns. An example 200 response, with placeholder values:

```json
{
  "group": {"id": "id", "display_name": "display_name", "type": "model_group"},
  "limits": [
    {"org_limit": 0, "source": {"type": "workspace"}, "type": "type", "value": 0}
  ],
  "models": ["string"],
  "rate_limit_id": "rate_limit_id",
  "type": "workspace_rate_limit",
  "workspace_id": "workspace_id"
}
```

Sofia can hand this object to the code that already renders entries from the GET call. It reflects her request, although the change itself takes effect within about an hour.